On Claude Models on Google Cloud (Anthropic managed), Terraform can work in the Default Workspace without your creating a new one. If you want a different workspace, there are two routes: the Claude Console, or an `anthropic_workspace` resource kept in a configuration separate from the one that uses the workspace. Whichever you pick, its ID goes in the Anthropic Terraform provider's required `workspace_id` argument.